With the Intuit Accountant Suite plugin for Claude, control over approvals rests with the user. The marketplace listing states: "You choose which actions need your approval, with a full audit log of completed work." The user thus decides which actions must wait for their sign-off, and the work that has been completed is recorded in an audit log.